**Finding working code to read**

Jonas, a TypeScript developer, understands the idea of a Model Context Protocol (MCP) server sending users to a web page for sign-in or payment. He learns best from code, though, and wants to see both ends implemented before writing his own.

The feature is URL mode elicitation, introduced by MCP proposal SEP-1036 (created 2025-07-22, status Final). The proposal lists a client/server reference implementation in TypeScript: the `feat/url-elicitation` branch of ArcadeAI's `mcp-typescript-sdk`. It is linked as a comparison against `main` of the modelcontextprotocol/typescript-sdk repository:

```
https://github.com/modelcontextprotocol/typescript-sdk/compare/main...ArcadeAI:mcp-typescript-sdk:feat/url-elicitation
```

Jonas can study the client side and the server side there. SEP-1036 is preserved as a record of the design as accepted and does not reflect later protocol changes, so he should check his own implementation against the current MCP specification and its changelog.